**`client.Beta.Webhooks.Unwrap` as the entry point of a webhook handler (Go, beta)**

In the Anthropic Go SDK, `client.Beta.Webhooks.Unwrap` turns an incoming Claude Managed Agents webhook request into an event value. Its inputs are the raw request body and the HTTP headers. It checks the signature against `ANTHROPIC_WEBHOOK_SIGNING_KEY`, parses the payload, and returns the event along with an error value. The handler then picks its code path from `event.Data.Type`.

```go
event, err := client.Beta.Webhooks.Unwrap(rawBody, r.Header)
if err != nil {
    panic(err)
}
switch event.Data.Type {
// one case for each event type the handler acts on
}
```